`crm-autopilot` runs in log mode as Step 4 of the grow-pipeline skill in Anthropic's Small Business plugin. Its input is every touch that was sent or drafted, including who, when, and where the touch sits in the sequence. It logs activity against the right contact and deal, puts a dated next step on every open row, and surfaces quiet prospects for the next pass. When there is no CRM (customer relationship management system), the log goes to a lightweight spreadsheet so the next run knows who was already contacted and nobody gets the same opener twice.